The fast mode rate limit for Claude Opus 5.6 and Claude Opus 5.5 is a single shared limit. Fast mode is the Claude Platform option for higher output tokens per second, and its rate limit is separate from the standard ones. The sharing applies on platforms where both models have fast mode, and there the two models do not each get a limit of their own.